Agent view in Claude Code, introduced on May 11, 2026, is presented by Anthropic as an answer to the difficulty of running agents in parallel. Anthropic says that before the feature existed, a user doing parallel work probably had to manage multiple terminal tabs, a tmux grid, and "an overloaded mental ledger of what you need to tackle next."